**Q: Before I spend time on it, could you tell me what the research summary from Anthropic's clinical-trial-protocol skill (anthropics/healthcare on GitHub) actually covers?**

A: The skill gives Claude a markdown template titled "Clinical Research Summary: [Intervention Name]" with seven headings:

```markdown
## Intervention Overview
## Similar Clinical Trials
## FDA Regulatory Pathway
## FDA Guidance Documents
## Study Design Recommendations
## Key Insights and Recommendations
## Next Steps
```

Intervention Overview records the type (device or drug), the indication, a brief description and the mechanism of action. FDA Guidance Documents lists relevant guidance with links and key excerpts. Key Insights and Recommendations holds synthesized recommendations for protocol development, and Next Steps applies if the user wants to proceed with full protocol development. The summary is the deliverable of the skill's Research Only mode.